To learn how many copies of Claude Code your shell can reach, ask it for all matches in PATH, the directories it searches for programs. In Windows PowerShell the command is `where.exe claude`, and the message `INFO: Could not find files for the given pattern(s).` tells you that PATH contains none. On macOS and Linux the command is `which -a claude`, where an empty result, `claude not found` or a line with `no claude in` carries the same meaning. Conflicting copies matter because they can cause version mismatches.